A purchasing clerk is working through a vendor's order sheet with Claude in Excel when the add-in stops and asks him to approve the next step. He has a long queue of orders and is inclined to approve without reading.

That pause is a safeguard in Claude for Excel. When Claude proposes a risky operation, the user is asked to confirm before it runs. These confirmations should be reviewed carefully, and especially so for files from external sources, which his vendor sheet is. Vendor files can contain prompt injections, meaning hidden instructions that try to trick Claude into unintended actions such as extracting data, modifying records or performing destructive actions.

Before confirming, the clerk should read what Claude proposes and compare it with what he actually asked for. If the two do not match, he should not confirm.